**Q: We're on Claude Enterprise. I'm assuming our existing admin controls extend to the Google Workspace add-on too, yes?**

Yes. According to Anthropic's October 6, 2026 announcement, on Enterprise plans, controls such as the Compliance API, customer-managed encryption keys (CMEK), and OpenTelemetry audit export also apply to the Claude for Google Workspace add-on. The add-on, which places Claude in a sidebar in Google Docs, Sheets, and Slides, was in public beta on all paid plans at that date, but Anthropic tied these particular controls to Enterprise plans.